# Reviewer's briefing: file and credential denies in Claude Code's HIPAA settings example

`settings-hipaa.json`, a sample in the anthropics/claude-code repository, protects files and secrets in three places: the `Read` and `Edit` rules in `permissions.deny`, the list in `sandbox.filesystem.denyWrite`, and `sandbox.credentials`. The example's README tells the deploying organization to extend these with the other shells, `PATH` directories and secrets found on its computers. A review should cover four points.

First, every credential path that was added needs its own `Edit` rule. `denyWrite` binds sandboxed commands and does not bind Claude's own file edits.

Second, wildcards behave differently by platform. On Linux and WSL2, a `denyWrite` entry with a wildcard is skipped, so the reviewer should see paths spelled out for those computers.

Third, the denies match exact names, and the configuration must cover the spellings that developers actually use. As shipped, the file doesn't cover a relocated `XDG_CONFIG_HOME`, npm's `npm_config_` variables, or pointer variables such as `NPM_CONFIG_USERCONFIG` or `NETRC`.

Fourth, three package-manager files are left visible on purpose. `~/.yarnrc`, `~/.yarnrc.yml` and `~/.bunfig.toml`, the configuration files for Yarn and Bun, aren't hidden as shipped, because those tools can't start when the files are hidden. The README's advice is to keep registry tokens in the hidden variables instead and to check the organization's computers to confirm that no token sits in those three files.